Whether Anthropic's human review applies to a Workspace, where retained safeguards data goes, and where transcript copies go are three separate optional settings in Terraform: `human_review`, `safeguards_storage`, and `transcripts_storage`. The destination for safeguards data is written as `external`, `internal`, or `none`. All three settings are members of `inference_data_privacy` on `anthropic_beta_workspace` in the Anthropic Terraform provider, an argument that works only when `betas` contains `efs-2026-10-01`.